"Static vs. Dynamic Understanding" is Intuition Pump #4 among the ideation prompts in the scientific-problem-selection skill of Anthropic's Bio-Research plugin. Its premise is that we understand biological "parts lists" but rarely understand dynamic processes. The key insight it states is that most observations come in single-timepoint, single-perturbation format. Biological systems, however, are dynamic, and the skill compares them to humans flowing through Grand Central Station or money moving through financial systems.